Last quarter's ticket at a bakery-supply distributor is marked done: vendor release authenticated. Now an upgrade of the ordering system's MCP tunnel in Claude Enterprise is due, and the engineer wonders whether the old ticket still covers it, or whether the deployment tooling handles it from here.

Neither is true. Anthropic's release workflow signs three artifacts: the Helm chart, the `tunnel-gateway` image (the proxy) and the `tunnel-client` image. Those signatures go unchecked by Helm, by Argo CD and by Docker, so the team has to check them itself before each install or upgrade.

The engineer opens a fresh ticket. It takes the chart version and three digests from the MCP tunnel releases page, then uses cosign 3 or later to check signatures and provenance. Images that the company rebuilt with a forward proxy's certificate authority (CA) have no Anthropic signature, so the check covers only the published ones.